**Switching tracing off, or tuning it, while building an Anthropic Java client**

Both decisions about a client's OpenTelemetry tracing, turning it off and adjusting it, are made at the same point in the Anthropic Java SDK's client builder. A client that should not be traced is built like this:

```java
var quietClient = AnthropicOkHttpClient.builder().fromEnv().openTelemetry(false).build();
```

A client that needs custom tracing settings receives a built `OpenTelemetryOptions` object in place of `false`. Either way, the builder method to call is `openTelemetry(...)`.